A managed IT provider runs the same Python report for several Claude Enterprise customers. It works for most of them and raises `KeyError` for one.

In the Claude Enterprise Analytics API, per-product metric objects, such as Office Agent or Cowork metrics on a user-activity record, are present on every record. An organization that does not use the product sees zero counts, never a `null` object. The exception is Chat and Cowork unified (Cowork's features inside claude.ai chat): deployments that do not offer it leave its fields out of the response. The report should look that key up defensively:

```python
unified = record.get("chat_cowork_unified_metrics")
if unified is None:
    print("Chat and Cowork unified is not offered here")
```

Individual fields inside these objects can still be `null`. That means the value is not available, so it should not be displayed as zero.